A tractor-rental marketplace narrowed what its dealer-support role may do, gave one environment its own list of hosts, and had its in-house permission service block one part of a memory store. The plan to return to 0.18.0 assumes that all three rules survive.

None of them carries over unaided. Self-hosted Claude Managed Agents 0.18.0 and earlier ignore an environment's own host list and any changes to what a role may do, so those limits have to be enforced in the firewall or identity provider.

These releases also ask your own authorization service about a whole resource, such as a memory store, and never about its parts. Where a rule denies only a part, change it to deny the whole resource, and do so before rolling back.